**Where the record of an incident lives**

Four things stay together when a team works an incident in a chat channel with Claude as a member: the request, the diagnosis, the authorization given by a human, and the fix. Because none of them leaves the place where the incident was handled, the channel serves as the audit trail. This claim comes from "The AI-native SDLC playbook" by Louis Claxton, dated August 21, 2026, where SDLC stands for software development lifecycle. The product it describes is Claude Tag, which puts Claude in such channels under its own identity.